Reading her review brief, an advisor named Joanne notices that it cites no news stories, though one of the topics has been widely covered. She wonders why Claude left them out.

The `pre-meeting` skill in Anthropic's Claude for Financial Advisors plugin tells Claude to write the prep only from the systems the skill names and from what the advisor provides. Web results, fetched pages, and articles, analyst notes or studies recalled from memory are not to add to, fill out or check the document. Outside content comes from a connected, vetted provider or not at all.

The skill's reason is that a web result is often wrong or lacks the context to help an advisor, and unvetted content that sways a client's decision is a liability a vetted provider's content is not. The limit covers Claude's own initiative, so Joanne can still ask for a search herself.